**What to load before opening a .xafml file**

Files such as `Model.xafml` and `Model.DesignedDiffs.xafml` make up the Application Model in DevExpress XAF (eXpressApp Framework), and the Model Editor is the tool that edits them. One skill in the Claude marketplace plugin Dx Xaf exists to change or explain this model. By its own description, it should be loaded first, ahead of any reading or editing of a `.xafml` file. That skill is `devexpress-xaf-application-model`.